The moment at which a two-credential mistake surfaces depends on the SDK language, for SDKs that use Claude API version `2026-10-21`. In Go v2 it appears at request time: `anthropic.NewClient` has no error to return, and each request from that client fails. In C# v13 it appears while setting the second credential, as an `ArgumentException`. In Java v3 it appears when the builder finishes, as an `IllegalStateException` from `build()` that names the conflicting credentials.

```java
// build() throws an IllegalStateException in v3
AnthropicClient client = AnthropicOkHttpClient.builder()
    .apiKey(apiKey)
    .authToken(authToken)
    .build();
```